Priya, a freelance web developer, follows the stable release channel of Claude Code. Her workflow was tuned on version 2.1.323, and she doesn't want an update to leave her on something older.

Claude Code's `minimumVersion` setting fits her goal. It keeps both background auto-updates and the `claude update` command from installing any version below the one she names. She adds it to her user settings in `~/.claude/settings.json`:

```json
{
  "minimumVersion": "2.1.323"
}
```

The key only constrains updates. If an older copy of Claude Code is already installed, `minimumVersion` doesn't stop it from starting. Making Claude Code refuse to start below a version also takes `requiredMinimumVersion`, which works only in managed settings, the settings an organization deploys, and requires Claude Code v2.1.163 or later.